One morning run of the baseline and one afternoon run of a new configuration, from a different laptop, showed a Claude-powered homework tutor answering slightly faster. The developer wants to ship the change on that evidence.

In an eval hill-climb, where an app is changed and re-measured round by round, a latency difference has to clear four noise rules before it counts:

- Interleave the configurations instead of timing them in separate blocks.
- Run three full passes for the configuration being kept and three for the baseline that it is compared with.
- Keep the measuring client and the path fixed.
- Report "can't tell" when that is the result.

The tutor comparison breaks the first three. The developer reruns it interleaved from one machine, three passes each, and writes "can't tell" if the gap doesn't stand out from the noise.